**I just joined a team that runs everything on ClickHouse Cloud and I have no idea what lives where yet. Could Claude help me look around without me clicking through everything by hand?**

Yes, the ClickHouse plugin for Claude Code covers that kind of exploration. It connects Claude to your ClickHouse Cloud databases and lets you browse at four levels: organizations, services, databases and table schemas. All of this happens through natural conversation, so you can ask Claude in plain language which services exist, which databases you have, or what the schema of a particular table looks like. The plugin is listed under the name ClickHouse in the Claude plugin marketplace.